**Overriding Claude Code's git context for one session**

Sometimes the git context that Claude Code supplies needs overriding for just one session rather than through a settings file. That context is the built-in commit and pull request instructions plus the git status snapshot, and its settings-file control is the `includeGitInstructions` key. The single-session override is named `CLAUDE_CODE_DISABLE_GIT_INSTRUCTIONS`. Where both it and `includeGitInstructions` are in play, the override wins for that session.